**Runbook review: restore procedure for self-hosted Claude Managed Agents on Kubernetes**

The draft runbook restores a backup taken on a release later than 0.20.0. Its outline reads:

```
1. Scale the servers to zero.
2. Rename the databases so the restored one takes the current name.
3. Start the old server.
```

**Step 1 leaves sandboxes running.** Everything must be stopped ahead of the swap, or sessions created since the backup can lose files that nobody has copied yet. The dispatcher, which manages sandboxes, goes first along with the sandbox pods, and the servers follow. Add this block before step 1, run for every environment with its own namespace after `-n`:

```bash
kubectl -n cma scale deployment cma-dispatcher --replicas=0
kubectl -n cma wait --for=delete pod -l anthropic.com/role=dispatcher \
  --field-selector=status.phase=Running --timeout=2m
kubectl -n cma delete pod -l anthropic.com/role=sandbox
```

**Old secrets become usable at step 3.** The restored database contains the secrets as they were at backup time, and they are available to the server immediately on startup. Insert a step before it: for each vault credential replaced or removed since the backup, revoke the earlier one at the issuing service.

**Step 3 also restarts old work.** A backup from 0.20.0 or later can hold scheduled deployments and workflow runs that begin again once a server is up, so both need to be stopped between steps 2 and 3. The server picks up every dynamic workflow run that was open when the backup was taken, which means actions can happen twice. With no server running, list the runs using `cma-server sched` and end any that must not continue. Backups from releases before 0.20.0 don't need this step.